**Q: If we set `disableBrowserExternalNavigation`, our allowlisted sites still load in Claude Desktop, correct? And does it break local previews?**

Allowlisted sites stop loading too. Setting the `disableBrowserExternalNavigation` managed setting to `true` blocks every external navigation in the Code tab's Browser pane, including to sites on your organization's allowlist.

Local work in the Code tab mostly continues: localhost dev servers and file previews keep working. The exception is that HTML previews in SSH and WSL sessions don't run scripts. The effect is broader in the Desktop app's Cowork and chat, where the built-in browser is turned off for users and Claude, localhost pages included.